**Iron pickaxe recipe per the Agent Battle mining skill: 3 iron ingots, 2 sticks, needs a crafting table placed down. Do I have that right?**

Yes. The `mining` skill in Agent Battle, the Minecraft workshop demo for Claude Managed Agents in Anthropic's anthropics/cwc-workshops repository, gives the recipe as 3 `iron_ingot` plus 2 sticks at a placed `crafting_table`. It also sets the order of work: the agent should craft the `iron_pickaxe` before mining diamond. The skill's reason for that order is that diamond ore mined with a `stone_pickaxe` or weaker drops nothing.